`{"branch": "fix-fl` is all that a build-debugging assistant received of Claude's request to rerun a test job before the network dropped. Earlier in the same response came some reasoning and a paragraph diagnosing the flaky test. The developer wonders which pieces are worth keeping.

A streamed message from the Claude Messages API can hold several content blocks, of types such as `text`, `tool_use` and `thinking`. They differ in recoverability. A half-received tool use block or thinking block cannot be partially recovered; streaming can be resumed from the most recent text block.

Here that means dropping the JSON fragment and resuming from the diagnosis paragraph. On Claude 4.6 and later models, that text goes in a user message with an instruction to continue; on Claude 4.5 and earlier, it begins a new assistant message. If the tool is a strict tool, discard the partial output entirely and resend the request.